Explicit state handles, the server-issued identifiers described in the Model Context Protocol (MCP) proposal SEP-2567 (created 2026-03-11), are not limited to durable resources. They also fit less-persistent objects such as a browser context or an in-progress cart. A server adapts the pattern by giving the created object a limited lifetime, by making it discoverable only to the principal that created it, or by doing both. The state belongs to the server, the client holds a name for it, and authorization is checked on every call.